`startOwnVideo()` is the example function in the Zoom plugin's video-rendering guide that starts and renders the local user's video in the Zoom Video SDK for Web. A client is created with `ZoomVideo.createClient()`, and the session must be joined first. The function then gets the media stream, starts capture, looks up the current user and attaches that user's video.

```javascript
import ZoomVideo, { VideoQuality } from '@zoom/videosdk';

const client = ZoomVideo.createClient();
let stream;

async function startOwnVideo() {
  // Ensure you're joined first
  stream = client.getMediaStream();
  await stream.startVideo();
  const currentUser = client.getCurrentUserInfo();
  const videoElement = await stream.attachVideo(
    currentUser.userId,
    VideoQuality.Video_360P
  );
  document.getElementById('my-video-container').appendChild(videoElement);
}
```